**`get_session_info()`, `rename_session()` and `tag_session()`**

`get_session_info()`, `rename_session()` and `tag_session()` are the Python Claude Agent SDK functions for looking up and mutating an individual session, meaning one saved agent conversation history. Their TypeScript counterparts are `getSessionInfo()`, `renameSession()` and `tagSession()`. Apps use this group of functions to organize sessions by tag or to give sessions titles that a person can read.